**Q: I resumed a Claude Code session with `--resume` and the line my mod had placed in the transcript was gone. Bug?**

No, that's expected. A row, the line a mod adds to the terminal transcript with `$.ui.place` (Claude Code v2.1.314 or later), goes away in three situations:

- The conversation ends.
- The user rewinds past the row.
- The conversation is compacted, which removes the row only outside fullscreen rendering.

`--resume` doesn't bring the row back. Once the row has gone away, your mod shows it again by repeating the call:

```javascript
await $.ui.place({ id: 'build-status' })
```

Your `ui.render` hook for the `Placed` component then draws the row's content as it did the first time.